**Q: Our PRD never says "AI", but it talks about "personalized" results and "suggested" replies. Am I right that the launch-review skill still checks for AI in a case like this?**

You are. The launch-review skill in Anthropic's product-legal plugin (claude-for-legal repository) includes an AI detection check that runs before the walk through the review framework, and it tells Claude to look for AI even when the PRD doesn't use that label. The check covers a third-party model, an internally built model, an AI-powered vendor feature, automated scoring or classification, generative content, recommendations and predictions. The skill names five words as tells: "intelligent", "automated", "personalized", "generated" and "suggested". Two of those appear in your document.